A data analyst's team keeps its reporting in Google Cloud, and she has been handed a JSON key file for a service account. She wants Claude in Slack to call Google Cloud with that account, without the file's contents appearing in the conversation.

The Claude Tag API, which is in beta and available on a Claude Enterprise plan, has a credential type for this. When adding a credential to a bundle, she sets `auth.type` to `gcp_service_account_key` and places its fields beside it in `auth`: `key`, which is the text of the JSON key file sent as a JSON string, `scope`, and optionally `subject`. Agent Proxy then handles the secret on Claude's requests to the hosts she lists in `allowed_hosts`. Since anyone who can work with Claude where the bundle applies can have Claude use it, the account should have only the access Claude needs.